Prefix tests like `startswith("web_search")` and lookups by server or group name are both poor ways for a Python AI security server to spot an Anthropic-defined tool in Inference hooks (Claude Enterprise only). The group label, `toolset_name`, lacks stability as an identifier. The versioned value, for instance `web_search_20250305`, is meant for exact comparison with no parsing into parts. It appears on a tool call frame's `tool_use` block, where `info` below is that block's `tool_info`, under `tool_type`:

```python
known = info.get("tool_type") in {"web_search_20250305"}
```